**`KEYBOARD`, `CLICKS` and `ASK_FIRST` in Python**

`KEYBOARD` and `CLICKS` are sets of tool names you declare for a `confirm` approval callable in the Claude Python SDK's beta computer toolset. `ASK_FIRST` selects which calls go to a person via your own `ask_user()`. With `ASK_FIRST = KEYBOARD`, only keyboard input is reviewed; `KEYBOARD | CLICKS` adds clicks. Any tool missing from `ASK_FIRST` is approved, including one you add later.

```python
from anthropic.tools.computer import BetaComputerConfirmContext

KEYBOARD = {"type", "key", "hold_key"}
CLICKS = {
    "left_click", "right_click", "middle_click", "double_click",
    "triple_click", "left_click_drag", "left_mouse_down", "left_mouse_up",
}
ASK_FIRST = KEYBOARD  # or KEYBOARD | CLICKS

def confirm(context: BetaComputerConfirmContext) -> bool:
    if context.member not in ASK_FIRST:
        return True
    return ask_user(f'Allow the "{context.member}" tool?')
```